**JSON output and a silent stderr**

Lena's build pipeline runs Claude Code with `--output-format json` and parses the result. One of her deny rules seems to do nothing, and stderr contains no complaint about it.

The warning is somewhere else. With `--output-format json` or `stream-json`, and in a background session, Claude Code sends two permission rule warnings to the debug log instead of stderr: the one about an unrecognized tool name ("matches no known tool") and the one about a path rule such as `Write(docs/**)` ("is not matched by file permission checks"). This keeps machine-read output clean.

To see them, Lena adds `--debug` to the command and opens the captured log:

```text
~/.claude/debug/<session-id>.txt
```

A non-interactive run with text output would print the same warnings on stderr. Once she finds the line, she corrects the tool name or swaps `Write(docs/**)` for `Edit(docs/**)`.